After signing in with his personal account by mistake, Tomás, a QA tester at a ticketing company, is connected to the staging MCP server as the wrong user. His first idea is to hunt for the token file on disk and delete it by hand.

He can stay in the browser. In the MCP Inspector web client, the **Connection Info** panel offers **Clear OAuth state and disconnect** for the active server. The action removes the stored OAuth state for that server and ends the connection, after asking for confirmation. It applies to the active server, which is the one Tomás is working with.

Clearing in the web client also revokes the grant at the authorization server unless that server's **Revoke tokens on clear** setting is off. The confirmation tells him whether revocation will happen.